A Kajabi creator who wants to study audience and revenue can do so without leaving Claude. The Claude marketplace listing for the Kajabi connector attributes this to the connector's read tools, and it names three of them: `get_site_summary`, `list_orders` and `search_contacts`. These sit alongside the connector's tools for creating content such as courses and broadcasts.